When API responses are slow or stall in an application built on the Python Agent SDK, the controls are environment variables read by the Claude Code CLI subprocess. They include the wait for response headers (`API_TIMEOUT_MS`), the retry limit (`CLAUDE_CODE_MAX_RETRIES`) and the subagent stall watchdog (`CLAUDE_ASYNC_AGENT_STALL_TIMEOUT_MS`). To hand them to the subprocess, write the values as strings in the `env` option of `ClaudeAgentOptions`.

```python
from claude_agent_sdk import ClaudeAgentOptions

timeouts = {
    "API_TIMEOUT_MS": "120000",
    "CLAUDE_CODE_MAX_RETRIES": "2",
    "CLAUDE_ASYNC_AGENT_STALL_TIMEOUT_MS": "120000",
}
options = ClaudeAgentOptions(env=timeouts)
```